# Worked Example: Turning a Photo into a STEP File with Claude

**The application.** "Image to CAD" is an app where users drag and drop an image of a metal part, such as a bracket. The app then creates a STEP file. STEP is an industry standard for 3D models.

**The approach.** The app is built as a workflow, meaning a series of calls to Claude that addresses one specific problem through steps determined beforehand.

**The steps.** Suppose a user drops in a photo of a metal bracket.

1. **Describe.** The app feeds the photo to Claude and asks for a detailed description of the object.
2. **Model.** Working from that description, the app asks Claude to model the bracket using the CadQuery library.
3. **Render.** A rendering of the 3D model is created.
4. **Grade.** The app asks Claude to grade the rendering against the original photo. If there are issues, they are fixed and the process repeats.

The modeling in step 2 is based on the description from step 1, while the grading in step 4 returns to the image the user originally supplied.

**Why a workflow fits.** Nothing about the sequence has to be discovered at run time. The developer already has a good idea of exactly what should happen when an image file comes in, and the four steps are easy to write out in code as a predefined series. A photo of a different metal part would go through the same describe, model, render and grade sequence.